# Troubleshooting: Share is missing or refuses to add people on a Claude plugin

In claude.ai and the Claude desktop app, **Share** on a plugin's page gives the plugin to people you name in your organization. When it doesn't work, match what you see to a cause below.

**Share only copies a link or lists who has access.** Check where the plugin came from. Sharing works only on a plugin you created or uploaded yourself. A plugin you added from a marketplace, or one your organization provides, can't be shared, and **Share** on it does no more than copy its page link or show who has access.

**Share offers an upgrade to a Team plan, or you're on a personal plan and Share isn't there.** Sharing with specific people requires a Team or Enterprise plan.

**The dialog reads "Direct sharing is turned off for your organization".** Sharing between members is off, either for the whole organization or for your role. Ask an Owner of your organization to turn it on. In the meantime, **Share** still opens so that you can remove people, but you can't add anyone.

**Share is missing, and plugins and skills are turned off for your organization.** You can't change this yourself. Ask an Owner to turn plugins and skills on.

**Share is missing or only copies a link on your own plugin, and the plugin hasn't passed your organization's security scan.** Three states block sharing: the scan is still running, the scan has blocked the plugin, or the scan can't finish.